**Conversation between an on-call engineer and a teammate**

The two engineers maintain a service that calls `claude-opus-5-5` on the Claude API with Resumable Messages, the beta feature (header `resumption-2026-10-08`) that picks up an unfinished turn using a resumption token.

**On-call:** Our resuming requests started returning 400 errors after today's deploy. The value in `error.details.error_code` is `resumption_request_changed`.

**Teammate:** The feature's request rules set which fields are allowed to change when you resume. That code means a field, a beta header, the user profile or a block no longer matches what the token allows. It also appears when `max_tokens` is too low. What did the deploy touch?

**On-call:** We swapped the JSON serializer, and it sorts keys now.

**Teammate:** A different key order can count as a difference. Correct the request and send the same token. The API returned an error without restarting the turn.

**On-call:** A few failures come from our message threads, and they carry `thread_` codes.

**Teammate:** Treat those separately. Threads have special-case rules under Resumable Messages, including their own thread errors, so the fixes for `resumption_` codes aren't the ones to apply. The Message Batches API has special rules as well, so check them before the nightly batch job adopts the feature.

**On-call:** One thread request did return `resumption_token_required`.

**Teammate:** On a thread, that happens when a continue request from a paused response has no token and empty `messages`. Send the token, or continue without one if you don't have it.

**On-call:** The last case succeeded, but the response looks wrong, and nothing explains it.

**Teammate:** Report it to support and include the request ID of that response.